Before launch, the developer of a locksmith apprenticeship study aid on `claude-sonnet-5-5` drafts two backup plans for declined questions: name an Opus model as the substitute, or let the C# client do the switching. The app's requests send `between_tools`.

Each plan meets a restriction specific to `claude-sonnet-5-5`. In the array form of server-side refusal fallbacks (beta, on `client.Beta.Messages`), the only model it may name is `claude-sonnet-5`:

```csharp
Fallbacks = new([new("claude-sonnet-5")]),
Betas = ["server-side-fallback-2026-07-01"],
```

That server-side form is documented only for the Claude API and Claude Models on Google Cloud (Anthropic managed). The second plan would rely on `BetaRefusalFallbackHandler`, the handler that the Anthropic C# SDK sets on a client for other platforms. A `claude-sonnet-5-5` request that sends `between_tools` can't use that handler, which rules the plan out for this app.